**Q: Am I right that `autoCaption` is the only required field on the caption status event in the Zoom Video SDK for Web?**

Yes. `caption-status` fires when the caption status changes, and the boolean `autoCaption` is its one required field. The other four are optional: `language` (a string), `lang` (a number), `sessionLanguage` (a string) and `translationStarted` (a boolean).

```typescript
client.on('caption-status', (payload: {
  autoCaption: boolean;
  language?: string;
  lang?: number;
  sessionLanguage?: string;
  translationStarted?: boolean;
}) => {});
```

`language` and `lang` have similar names but different types, so treat them as separate fields. The payload is documented among the live transcription events in the events reference of the Zoom plugin, a partner-built Claude plugin in anthropics/knowledge-work-plugins.